**Q: Sonnet 5 and Sonnet 5.5 are both $2 input, so cached reads must cost the same too, right?**

They don't. Under Claude prompt caching, Claude Sonnet 5.6, Sonnet 5.5 and Sonnet 5 do match on four prices per million tokens (MTok): $2 base input, $2.50 for 5-minute cache writes, $4 for 1-hour cache writes and $10 output. Cache hits, meaning reads of an already-cached prefix, are where they split. Sonnet 5.6 and Sonnet 5.5 charge $0.10/MTok, while Sonnet 5 charges $0.20/MTok. Claude Sonnet 4.6 is higher in every column: $3 base input, $3.75 for 5-minute writes, $6 for 1-hour writes, $0.30 for hits and $15 output.